**Saved credentials leave a record with no set expiry**

Each time Claude Tag, Claude working in Slack, sends a request through a self-hosted Agent Proxy with a credential from the organization's settings, Anthropic may store an entry that the organization's data retention period doesn't govern and that has no set expiry. Credentials that hold just a secret reference count as well. The entry omits the path, headers, and body. It keeps a keyed hash of the host, the decision, the service type, and identifiers including session, credential, member account, and Slack team, channel, and thread. This is a usage record, distinct from a network event.